Messages that hung after a computer woke from sleep were one of the problems addressed for Code sessions over SSH in Claude Desktop. The 2026-07-14 release also let those sessions recover when the link dropped repeatedly, and it displayed a reconnecting indicator during restoration. These changes shipped in v1.21459.0 as improved SSH session connection handling.